To connect Claude to Bloomberg Law MCP for court docket research, a user can add the plugin that the Claude marketplace lists under the tagline "Legal intelligence powered by Bloomberg AI." That plugin is named Bloomberg Law. The marketplace description presents it as built for legal teams, with docket research, case monitoring and workflow integration powered by Bloomberg Law.